Amara consults for two companies and moves between their organizations in Claude Code several times a week. Each switch, and each fresh login, brought back the same dialog asking her to approve the organization's settings, even though nothing in them had changed.

The dialog is the approval prompt for managed settings. Claude Code 2.1.224 (August 7, 2026) changed its behavior: the prompt stopped re-appearing after a re-login or an organization switch when the organization's settings were unchanged.

Updating is the fix for Amara. She can run `claude --version` and move to 2.1.224 or later if she is behind. The change is tied to one condition, that the settings are the same as before, so it does not cover the case where an organization has modified them.